Eight headings are suggested for organizing a CLAUDE.md file for Claude Code, and an author is meant to pick only those that are relevant to the project. In order, the candidates run Commands, Architecture, Key Files, Code Style, Environment, Testing, Gotchas and Workflow. The list appears as "Recommended sections" in claude-md-improver, a skill that audits and improves these project context files and is published in the CLAUDE.md Management plugin of Anthropic's claude-plugins-official repository.